Top-level `await`, meaning `await` used directly in a module body outside any function, throws in older iframe contexts that host MCP-app widgets. Anthropic's `build-mcp-app` skill (mcp-server-dev plugin) lists this among the sandbox problems a widget can hit. Its fix is to wrap the module body in an async IIFE, an immediately invoked function expression, so that each `await` sits inside a function.

```js
(async () => {
  const app = new App({ name: "…", version: "…" }, {});
  // …
})();
```